Last quarter, a farm-equipment dealer switched on data retention in its AWS account for a different model. Now its parts-lookup assistant on Amazon Bedrock is due to move to Claude Opus 5.6, and the developer can't tell whether any setup remains.

Claude Opus 5.6 requires 30-day data retention unless the organization is eligible for zero data retention, and that requirement follows the model onto cloud platforms. Retention might need to be turned on there. On Amazon Bedrock specifically, retention an account already enabled for another model can also apply to Claude Opus 5.6, so the dealer's earlier change may reach this model too.

The developer should read the rules for data retention on Amazon Bedrock before switching. Those rules also say who can use Claude Opus 5.6 in AWS GovCloud (US).